**`disableSkillShellExecution` setting in Claude Code**

`disableSkillShellExecution` is a Claude Code setting that turns off injected shell commands, the `` !`<command>` `` placeholders that normally run before a skill is sent to Claude.

```json
{
  "disableSkillShellExecution": true
}
```

It covers skills and custom commands from user, project, plugin, synced or additional-directory sources. Each command is replaced with `[shell command execution disabled by policy]` and is not run. Bundled and managed skills are unaffected. The setting is most useful in managed settings, where users cannot override it.